**Q: Both `scope` and `source` show the same user in my effective spend limits output. What does that tell me?**

It tells you that the limit in that row is the member's own per-user limit. In the Claude API's List Effective Spend Limits endpoint (`GET /v1/organizations/spend_limits/effective`, Claude Enterprise organizations only), `source` is the scope that the spend limit was inherited from. Anthropic's example response shows the same case:

```json
"scope": {
  "type": "user",
  "user_id": "user_01WxYzAbCdEfGhJkMnPqRsTu"
},
"source": {
  "type": "user",
  "user_id": "user_01WxYzAbCdEfGhJkMnPqRsTu"
}
```

A `source` of type `user` marks a limit set for that individual member. `source` can hold other scope types too, such as `seat_tier`, `rbac_group` or `organization`.